After half a year of experiments, the workspace that Ingrid administers for a marketing agency is cluttered. Colleagues have left behind trial resources from Claude Managed Agents projects, and she has been tracking them in a spreadsheet that is always out of date.

Managed Agents provides resource lifecycle verbs for exactly this job of managing what a workspace accumulates over time. There are five of them: list, retrieve, update, archive and delete.

Ingrid can build her housekeeping routine on these verbs. She lists resources to see what exists, retrieves one to examine it, updates those that need changes, and uses archive or delete to clean up the ones that are finished with. These verbs are among the pieces to have in place before a Managed Agents app is put in front of real users.